**Tool-heavy agents and refusals partway through a call**

An agent that spends much of each turn calling tools may meet a refusal inside a tool call instead of in ordinary text. The turn can still pass to a fallback model at that point on the Claude API. In a stream, the client omits any block that closes with `incomplete: true`. The configuration that carries this behavior is server-side fallback together with the Resumable Messages beta.